On Thursday, Kwame meets a restaurant owner who prefers looking at a document to hearing a long explanation. The subject is a change of investment strategy, and Kwame, her advisor, needs something that shows the options for her own portfolio.

Preparing for a client conversation is one of the uses suggested for the J.P. Morgan Asset Management (55ip) connector in the Claude marketplace, which is open to existing 55ip clients only. An advisor generates a personalized Tax Transition Proposal to help illustrate transition scenarios, the possible ways of moving the client's existing holdings into a new strategy. The existing workflow also allows the advisor to create a PDF from the results. Among the connector's tools are `generate_proposal` and `generate_proposal_pdf`.

Kwame, an existing 55ip client, generates the proposal first and then creates the PDF from its results to bring to the meeting.